**Q: Self-healing at Doppel: email only, or going wider?**

Going wider. Doppel built its self-healing system to learn from real-world email threats, with Claude identifying the pattern behind an attack and suggesting changes that help detect similar threats later. According to Anthropic's case study on Doppel, the company is building the same approach into the rest of its products. That work is happening as Doppel expands its social engineering defense platform to protect both people and the AI agents that act on their behalf.